A bookkeeper in Lyon has started using Claude in her browser to draft client letters. She reads English slowly, so she keeps a translation tab open just to understand the menus and buttons. That workaround is unnecessary, because the Claude interface itself is available in multiple languages on both the web and desktop applications, and French is one of them. To switch, she clicks her profile icon in the lower left corner, opens the "Language" section, and chooses French. The interface updates automatically. The same steps apply in the Claude desktop application, since multilingual display is offered on both platforms.